An integration engineer named Tobias suspects that a teammate changed the stored login his agent uses for an external tool. He hopes to see the old and new settings side by side.

The Claude Compliance API activity feed, `GET /v1/compliance/activities`, gets him part of the way. When a vault credential's settings are updated on the API platform, the feed records a `platform_vault_credential_updated` activity. A vault is a workspace-scoped container of credentials for agents, and the activity identifies both objects through `credential_id` and `vault_id`. An excerpt looks like this:

```json
{
  "type": "platform_vault_credential_updated",
  "credential_id": "vcrd_01HX...",
  "vault_id": "vlt_01HX...",
  "updated_fields": ["display_name", "auth"]
}
```

The optional `updated_fields` array names the settings included in the update, such as "display_name", "metadata" or "auth". Their values are not recorded, so Tobias can learn that "auth" was part of the update but cannot see what it held before or after.